**Q: Is there anything in the Claude marketplace for people building DevExpress XAF apps?**

Yes, the Claude marketplace lists a plugin called Dx Xaf. It provides skills for DevExpress XAF, which stands for eXpressApp Framework. According to its listing, the skills cover business model, business logic, controllers, views, editors, filtering, appearance, validation, security, reports, and performance. They apply to both EF Core and XPO, so the plugin is not limited to one of those two. The listing page has an "Add to Claude" button and a "What's included" list. That list shows individual skills such as devexpress-xaf-business-model and devexpress-xaf-controllers, plus a component named Dxdocs that connects to api.devexpress.com.